**`main`, `./gradlew run` and `weather-all.jar`**

`fun main() = runMcpServer()` is the entry point of the Kotlin weather server in the Model Context Protocol (MCP) tutorial, where `runMcpServer()` is the function that creates the server and its stdio transport. `./gradlew run` starts the server directly during development. `./gradlew build` produces the shadow JAR for production use, and `java -jar build/libs/weather-all.jar` starts it. JDK 17 or higher is required.

```kotlin
fun main() = runMcpServer()
```

```bash
# Development
./gradlew run

# Production
./gradlew build
java -jar build/libs/weather-all.jar
```